**Q: I'm new to Zoom development, and my plan was to build a transcript bot with the Meeting SDK. That's the normal route, isn't it?**

A: Not according to the AI Companion Integration guide in the partner-built Zoom plugin for Claude (anthropics/knowledge-work-plugins). Under bot restrictions it states: "Meeting SDK does NOT support bots (use RTMS)". RTMS is the SDK that the guide recommends for live transcript streaming during meetings, and its client comes from the `@zoom/rtms` package. It has two prerequisites: RTMS access approval from Zoom and server infrastructure for WebSocket connections. In that guide, the Meeting SDK has a different job, which is controlling AI Companion features in embedded meetings.